Gustavo, a travel planner, has just added a weather server to his Claude app's settings file. He switches back to the Claude for Desktop window that has been open all morning and finds no sign of the new tools. His editor tab still shows unsaved changes.

Two steps remain after adding a Model Context Protocol (MCP) server to `claude_desktop_config.json`: save the file, then restart Claude for Desktop. Gustavo has done neither.

He saves the file and restarts the app. If the MCP interface elements are still missing, the entry deserves a second look, because Claude for Desktop shows them only when at least one server is properly configured. The server must sit under the `mcpServers` key, and its `cwd` field must hold the absolute path to the project directory.